**The Claude Cowork Adoption Ladder**

Anthropic's guide "Deploying Claude across your organization" describes the adoption of Claude Cowork with a maturity model of five levels, numbered Level 0 through Level 4. The model is a ladder: every rung rests on the one beneath it, and no one is expected to leap directly to the top. Anthropic explains that new teams exploring Claude Cowork most often ask some version of "where do I even start?", and that the ladder is the most useful answer it has found to that question.

The bottom rung, Level 0, treats Cowork as a chat Q&A. A user connects Slack or Drive, asks a question and receives an answer. The guide's sample request at this level is "Summarize what was decided in #project-atlas this week."

Level 1 is the point at which the user starts building something. Claude reads the user's files and connects to the user's tools in order to produce something new, which might be a deck, an email, a spreadsheet or a diagram. The sample request changes accordingly: "Here's the deal folder. Draft an investment memo." At Level 0 the result is an answer, and at Level 1 it is a newly made piece of work.

The guide also maps the levels onto Anthropic's products. Chat is everyone's Level 0. For knowledge work, Levels 1 through 4 take place in Claude Cowork, and for engineering the same progression takes place in Code.